General Legal is a law firm with a listing in the Claude marketplace. In that listing, the firm describes itself as combining "world-class attorneys with AI-native execution." The listing is for the General Legal connector, through which people working in Claude can send contracts to the firm's attorneys for review and receive redlined documents in return.